A person who lingers over your sign-up steps while adding your connector in Claude may need to be told to start the connection again from Claude. Before any redirect back, compare the present time with the time you stored alongside Claude's authorization request. In the beta flow for signing in with Claude, a late redirect gets refused by Claude, so skip it. The cutoff is a request saved more than 30 minutes earlier.